**Q: Finished the 4D lesson. What's next?**

In Claude Academy's AI Fluency for Creative Work course, the lesson after "The 4D Framework" puts the inner loop to work on your own practice. The inner loop is the pairing of Description and Discernment: describing what you want, evaluating what comes back, and refining. You will describe three things about yourself as a creator: what you make, how you make it, and how you work. Then you convert those descriptions into standards you can evaluate against. If you skipped the exercise in "The 4D Framework," do it first, because the next lessons build directly on it.